**Q: Does the Within plugin for Claude read from my company's own Within workspace? I assume it does, but I want to confirm what I could look at.**

Yes. The Within MCP, the plugin's Model Context Protocol connection, links to your Within workspace. Once it is connected, you can do two main things from your AI assistant. You can query your organization's processes, and you can explore the process index knowledge graph. That graph ties processes to the systems and teams associated with them, so it records relationships along with the processes themselves. The Claude marketplace listing for Within describes it as "the process index knowledge graph linking processes to systems and teams."